"Nothing was deleted," the phrase in the Compliance API 503s for `deletion_not_run` and `organization_data_location_unknown`, describes only the request that just failed. It is no evidence that a project in the new projects experience is intact: a previous request might have removed some of the project's sessions, or the project altogether. Find out whether the project is already gone before doing anything else. Should the content remain and still need deleting, pass the `request-id` response header to your Anthropic representative.